The CA key, meaning the key of the certificate authority behind a Claude Enterprise MCP tunnel, is kept in one of two places depending on the certificate option.

| Option | Location of the CA key |
| --- | --- |
| Setup token | In the deployment |
| Your own CA | In the deployment |
| Your own server certificate | In your own certificate system |

The second row is easy to misread: creating the CA yourself still puts its key in the deployment. When the key must stay out, your own server certificate is required.